Lena buys components for a furniture maker and is reviewing a possible new supplier. She wants a rounded view: ratings, financial health, exposure to hacking, sustainability and supplier diversity. She checks whether Dun & Bradstreet's plugin for Claude has tools named for those areas.

The D&B Risk Analytics plugin, which Dun & Bradstreet lists in the Claude marketplace, includes seven tools whose names line up with her checklist. Three carry scoring or risk-engine names: RAScoreAndRAtingsTool (spelled with a capital "A" in "RAtings"), RACompositeRiskScorecardTool and RARiskEngineTool. The other four each name a single topic: RAFinancialTool, RACyberRiskTool, RAESGTool and RADiversityTool, where ESG stands for environmental, social and governance. The listing gives these tool names without descriptions of what each returns, so the names are Lena's guide to where each topic sits among the plugin's 24 tools.